**Q: Am I right that headers, feature locks and the model list set in the Claude Office add-in manifest hit the whole organization equally? I need different values for different users.**

You're right. Setting `inference_headers` (extra gateway headers), `disabled_features` (locked features) or `available_models` (the picker override) in the manifest applies one value org-wide. Per-user values belong in the bootstrap endpoint, an HTTPS endpoint you host at `bootstrap_url`, from which the add-in fetches per-user JSON at startup that overrides manifest values for that user. In bootstrap, `disabled_features` is a JSON array instead of the manifest's comma-separated list. Extension attributes won't work for feature locks, because Anthropic's Entra app doesn't carry `disabled_features` as one.